The Claude desktop app is a standalone app that includes Claude Code and runs it outside an IDE or terminal. With it you can review diffs visually, run multiple sessions side by side, schedule recurring tasks, and start cloud sessions. After installing the app, open Claude, sign in, and click the **Code** tab to start coding. It works with a Claude subscription.